**When posting review findings to GitHub isn't available**

Setting `CLAUDE_CODE_DISABLE_NONESSENTIAL_TRAFFIC`, using a third-party provider, or lacking a claude.ai sign-in each rules out posting cloud review findings from Claude Code to a `github.com` pull request. The comment comes from the Anthropic API, not from your local machine: Claude Code hands over the session ID of the review, and the API publishes the stored findings using the GitHub account linked to Claude. This is the posting mechanism of ultrareview, the research preview feature run with `/code-review ultra`, on Claude Code v2.1.227 or later.